Viktor administers Claude Code for an engineering organization. He wants to push an extra request header to everyone from the server, and the header names the host that requests are addressed to. He expects it to apply as quietly as a harmless label would.

Custom headers go in `ANTHROPIC_CUSTOM_HEADERS`, in `Name: Value` format, but Claude Code treats certain headers with more care. A value that sets a credential header, an org or tenant header, a routing header, or an API-behavior header falls in this group. `Authorization` and `Host` are examples. When server-managed settings deliver such a value, it counts as a setting that needs approval, so Viktor should plan his rollout around that step.

Delivery through a project file is governed differently. When such a value comes from project settings (`.claude/settings.json`) or local settings (`.claude/settings.local.json`), it follows Claude Code's rules for when `env` values apply.